**A Skills request to the Claude API fails with `BadRequestError`**

Sending the `skills-2025-10-02` beta flag with no code execution tool, as in this Anthropic Python SDK call, produces an error:

```python
# Incorrect: missing code_execution tool
response = client.beta.messages.create(
    model="claude-sonnet-4-6",
    messages=[...],
    betas=["...", "skills-2025-10-02"],
)
```

The message reads `BadRequestError: Skills beta requires the code_execution tool to be included in the request.` The Claude Cookbook's Skills notebook (October 2025) resolves it by adding one argument to the call, which declares the code execution tool:

```python
tools=[{"type": "code_execution_20250825", "name": "code_execution"}]
```